**I've inherited a script that manages encryption keys and buckets with an API key. Which of its Admin API calls should I expect to need a different credential?**

Look for requests that change where your Claude Console organization's data is stored or how it's protected. Those are sensitive actions, and by default they need an access token with the `org:admin` scope. Under `/v1/organizations`, they include:

```
POST /external_keys
POST /external_keys/{external_key_id}
POST /external_storage
POST /external_storage/{external_storage_id}
POST /external_storage/{external_storage_id}/activate
POST /providers/google/projects/{project_number}/data_controls
```

The first two create or change an external key. The next three create, change or activate External Storage. The last sets the encryption keys or buckets for Claude Models on Google Cloud (Google managed). Workspace calls that set an external key or External Storage belong to this group too.